**Q: We revoked a runner token for Claude Code last week. Is that in the activity feed, and can I read the token's value from the entry to match it up?**

The revocation is tracked, but the value isn't there. The Claude Compliance API activity `claude_code_credential_revoked` records that a Claude Code credential was revoked, and the credential itself is never recorded. One activity type covers four kinds of credential: a runner pool key, an agent proxy key, a runner token and a session token. Filtering on it can therefore return revocations of the other three kinds as well as runner tokens.

```
GET /v1/compliance/activities?activity_types[]=claude_code_credential_revoked
```